**`sonnet` and `opus` aliases on cloud providers (Claude Code 2.1.332)**

The `sonnet` model alias was changed in Claude Code 2.1.332 to mean Sonnet 5.5 on Google Cloud's Agent Platform and on Microsoft Foundry, and Foundry's `opus` alias was changed to Opus 5.5. On Amazon Bedrock, `sonnet` stayed at Sonnet 4.5. The release also made Sonnet 5.5 the default model on Microsoft Foundry, telling users to deploy `claude-sonnet-5-5` or set `ANTHROPIC_DEFAULT_SONNET_MODEL` to a model they had deployed.